`anthropic-beta` is the HTTP header through which a raw request opts in to the Claude Managed Agents beta. On each raw HTTP request to a Managed Agents endpoint, send it with this value:

```http
anthropic-beta: managed-agents-2026-04-01
```

One exception exists. When the documentation page for the particular feature you are calling gives different header instructions, those instructions take priority over this default.